The need for precise citations ranks among the key indicators for using Claude to summarize legal documents. Proper attribution and citation are crucial in a legal summary because they support its credibility and its compliance with legal standards. When prompted, Claude can include accurate citations for the legal points that a summary references, making review and verification easier for legal professionals.